Dana's catering business bills corporate clients after each event. One client is 45 days late on an invoice, and she wants to know how serious her unpaid bills look overall.

The business-pulse skill in Anthropic's Small Business plugin grades this as AR aging, where AR means accounts receivable, the money customers owe, sorted by how long it is past due. Its default cutoffs are:

- Green: no invoices past 31 days
- Yellow: any invoice 31–60 days past due
- Red: any invoice 60+ days past due, or a total 61+ day bucket above 10% of AR

Dana's 45-day invoice makes her AR aging yellow. Red has two separate triggers: a single invoice reaching 60 or more days past due is enough, and so is the oldest bucket growing beyond a tenth of all receivables. The thresholds file treats these as editable defaults.